Control over everything on the sandbox host and control over what a profile (one kind of agent) may ever hold are separate powers in the openshell-policy reference for Claude Managed Agents. Full control of the host is available to the OpenShell gateway and the operator, and to no sandbox, through the Docker socket. Changing a profile's upper limit on network access requires a secret that the policy owner keeps away from every machine that runs agents, which is the ceiling signing key.